# Worked example: translating five requirements into Claude Code managed keys

A platform team has deployed `managed-mcp.json` and also uses server-managed settings, the policy delivered from the claude.ai console or a gateway. It lists five requirements, and each maps to keys that Claude Code accepts only from a managed source.

1. **"Keep claude.ai connectors available."** The team adds `allowAllClaudeAiMcps`, so the connectors that Claude Code fetches itself load beside the deployed `managed-mcp.json` instead of being suppressed.
2. **"Allow channels, with our own list of plugins."** `channelsEnabled: true` comes first, because `allowedChannelPlugins` requires it. That allowlist names the channel plugins that may push messages, and setting it replaces Anthropic's default allowlist.
3. **"No `command` plugin sources."** `disableCommandPluginSources: true` blocks them on v2.1.229 or later. On v2.1.238 or later it also blocks marketplace `headersHelper` commands, apart from a marketplace declared by managed settings. Had the team omitted the key, it would have followed `allowManagedHooksOnly`.
4. **"No loading extras from launch flags."** `disableSideloadFlags`, which needs v2.1.193 or later, rejects `--plugin-dir`, `--plugin-url`, `--agents` and `--mcp-config` at startup. The team notes that a cloud session still starts and instead ignores server-delivered `--mcp-config` servers, with some exceptions.
5. **"Stop if fresh policy can't be fetched."** `forceRemoteSettingsRefresh: true` gives fail-closed enforcement: a session that fetches server-managed settings waits for a fresh fetch at startup and exits on failure.

Three of the keys appear in this excerpt of the team's managed settings:

```json
{
  "channelsEnabled": true,
  "disableCommandPluginSources": true,
  "forceRemoteSettingsRefresh": true
}
```